**GitHub Actions issuer for Claude WIF. Exact URL and Python, please.**

The issuer URL is `https://token.actions.githubusercontent.com`, and it pairs with `jwks={"type": "discovery"}`. A federation issuer is how Claude Platform's Workload Identity Federation (WIF) registers an OIDC identity provider with your organization. The `discovery` type is for providers that serve `/.well-known/openid-configuration` at the issuer URL. With the Python SDK:

```python
import anthropic

client = anthropic.Anthropic()

issuer = client.organization.federation.issuers.create(
    name="github-actions",
    issuer_url="https://token.actions.githubusercontent.com",
    jwks={"type": "discovery"},
)

print(f"id: {issuer.id}")
print(f"issuer_url: {issuer.issuer_url}")
```

This Admin API call authenticates with an `org:admin` OAuth access token, and an Admin API key won't be accepted. The returned ID begins with `fdis_`.